Before letting an agent work unattended on her game studio's build files, Hana starts sketching wrapper code to approve risky actions, restrict network access and stop runaway loops.

Claude Managed Agents already has native safety rails for these jobs, and the design notes in cma-primitives.md for the launch-your-agent skill recommend using them instead of hand-rolled guardrails. The notes name six: `always_ask` permission policies, a `limited` networking allowlist, `read_only` memory, the `max_iterations` bound, a per-session `budget`, and a workspace spend limit.

Hana's sketch maps onto these directly. An `always_ask` policy addresses approvals, and `limited` networking confines the agent to an allowlist. The `max_iterations` bound on an outcome defaults to 3 and goes up to 20. The `budget` caps one session's list cost only, so the workspace spend limit in the Console supplies the wider ceiling.